Recurring mistakes, preferences shared across a team, and workflows that agents converge on are examples of patterns an individual agent can't see by itself. Anthropic says a scheduled review process in Claude Managed Agents brings such patterns to the surface and also reorganizes memory to keep it high-signal while it evolves. Long-running work and multiagent orchestration are where the company considers this especially useful. The process is named dreaming, and it launched as a research preview on May 19, 2026.